A freelancer running a Node.js backend for a photography workshop needs a function that signs join tokens for its video critiques. Some attendees have no identifier in his system.

The Video SDK authorization reference in the partner-built Zoom plugin for Claude gives a server-side example. It uses the `jsonwebtoken` package, signs the JWT (JSON Web Token) payload with the SDK Secret using `HS256`, and falls back to an empty string for the optional `user_identity` claim when none is given:

```javascript
const jwt = require('jsonwebtoken');

function generateSignature(sdkKey, sdkSecret, topic, role, userIdentity) {
  const iat = Math.floor(Date.now() / 1000) - 7200; // 2 hours ago
  const exp = Math.floor(Date.now() / 1000) + 10;   // 10 seconds from now

  const payload = {
    app_key: sdkKey,
    tpc: topic,
    role_type: role,
    user_identity: userIdentity || '',
    iat: iat,
    exp: exp
  };

  return jwt.sign(payload, sdkSecret, { algorithm: 'HS256' });
}
```

For attendees without an identifier, he omits `userIdentity`, and the Zoom Video SDK token is still signed.